**Briefing: the Benevity plugin for Claude**

Benevity is one of the plugins listed on the Claude marketplace. Its listing is at claude.com/marketplace/plugins/benevity and carries the tagline "Find and engage with verified nonprofits." The page also has an "Add to Claude" link.

*Purpose.* The plugin is for people who are looking for a cause to support. The listing names two kinds of support, donating and volunteering, and it calls the causes that a user can search for "trusted." A person who wants to give money and a person who wants to give time are therefore both within the plugin's stated purpose.

*Data.* Searches draw on a database that belongs to Benevity. The marketplace listing puts the size of that database at more than 2.3 million nonprofits and describes them as verified. The figure is stated as a lower bound, so the accurate way to quote it is "more than 2.3 million" and not an exact count. Both the number and the word "verified" are claims made in the listing.

*Tools.* The plugin provides two tools, and each name begins with the word Benevity:

- Benevity Nonprofit Search
- Benevity Get Nonprofit Details

Going by their names, the first tool looks for nonprofits and the second retrieves details about a nonprofit. Together they make up the full tool list shown for the plugin.